**Q: I'd like a countdown in my Claude Code status line showing when the prompt cache goes cold. What should I read?**

Use two fields from the `prompt_cache` object, available in Claude Code v2.1.251 or later. `ttl` is the cache lifetime of the current cached prefix, either `"5m"` or `"1h"`. `expires_at` is the moment that prefix leaves its TTL and goes cold, given in Unix epoch seconds, the same unit as `rate_limits.*.resets_at`. Subtract the current time from it for a countdown.

Guard against `null`: `expires_at` has no value when the last response reported no cache tokens.

```bash
jq -r '.prompt_cache.expires_at // empty'
```